**Our tools look up records by exact string match on the arguments the model sends. It has worked for ages on Claude Haiku 3. Anything about Claude Haiku 5.5 that could upset it?**

Yes: trailing newlines. Claude 4.5 and later models, including Claude Haiku 5.5, keep trailing newlines in the string parameters of tool calls. A value your lookup expects as `"invoice-42"` could arrive as `"invoice-42\n"`, and an exact comparison would then miss.

Make your matching allow for that. In Python, for example:

```python
if value.rstrip("\n") == expected:
    ...
```

Review every place that compares tool call strings exactly. This applies to code written for Claude Haiku 3.5 as well as Claude Haiku 3.